A screenwriting studio tests scene drafts against Claude Mythos 5.2, Claude Mythos 5 and Claude Opus 5.6. It wants a hosting option where all three can hand a declined scene to a backup model automatically.

Client-side fallback does that handoff. It is beta SDK middleware for the Messages API that retries a refused request on models the developer lists. Its broadest coverage is twelve models: Claude Fable 5.2, 5.1 and 5; Claude Mythos 5.2, 5.1 and 5; Claude Opus 5.6, 5.5 and 5; Claude Sonnet 5.6 and 5.5; and Claude Haiku 5.5.

Four options carry the whole set: the Claude API, Claude Models on Google Cloud (Anthropic managed), Claude Models on Google Cloud (Google managed), and Microsoft Foundry (hosted on Anthropic). The studio can pick any of them, then add `BetaRefusalFallbackMiddleware` to its Python client and call `client.beta.messages.create`.